**Reading a tool list: the Domino's India plugin for Claude**

A plugin's description says what it is for, and its tool list shows the operations that Claude can call. The Domino's India plugin in the Claude marketplace on claude.com offers a compact case for reading the two together. It is an ordering MCP (Model Context Protocol) integration for India only, built so that discovering, customising and ordering a Domino's meal all happen within the chat with Claude.

The marketplace listing names four capabilities: browsing the latest menu, customising a meal, unlocking offers and ordering. Behind them are 15 tools. The listing gives the tool names without individual descriptions, so the grouping below follows the names alone.

- **Menu and suggestions:** browse-menu, get-product-recommendations
- **Store and address:** resolve-delivery-store, get-saved-addresses
- **Offers, loyalty and wallet:** get-applicable-promos, get-loyalty-menu, manage-loyalty-enrollment, get-wallet-balance
- **Cart and ordering:** initialize-shopping-cart, place-order, get-recent-orders-for-reorder
- **After the order:** order-status, track-live-order
- **Authentication:** manage-auth-otp, refresh-auth-token

Three of the four advertised capabilities have a tool with a matching name: browse-menu for the menu, get-applicable-promos for offers and place-order for ordering. Customisation is the exception, since none of the 15 tool names mentions it. The names also cover subjects that the four capabilities leave unmentioned, including loyalty enrollment, wallet balance, saved addresses, reordering from recent orders and live order tracking. In manage-auth-otp, OTP stands for one-time password.